Microsoft Purview label blocking, which keeps Claude from acting on files and email with chosen sensitivity labels, was generally available for Claude Enterprise as of Anthropic's December 9, 2026 announcement. Three related features were in beta on that date: inference hook file checks, label IDs in the Compliance API, and connector visibility. Anthropic said that availability varies by organization.